To save effort, an SRE at a car-sharing app wants to point the existing deployment at the newest chart and let Argo CD sort it out. The deployment connects Claude to the fleet status service, and its admin page carries the banner "This is a beta tunnel".

An MCP tunnel with that banner in Claude Enterprise can't be upgraded in place, and its chart must never be changed. With Argo CD or `helm template`, nothing stops chart 3 from replacing the old install.

The safe route is a second install next to the first:

- Use the name `mcp-tunnel-3` in place of `mcp-tunnel` in each step and command, for the new install only.
- Keep the new files in their own directory.
- Follow the Helm setup or the Docker Compose setup through the test tool call.

The old tunnel stays running until it's replaced.